# Governing an agent: its calls, its activity and its identity

An operator of Claude Managed Agents faces three separate questions, and the releases of December 8 and 9, 2026 supplied a mechanism for each.

## Which calls may run?

On December 9, 2026, custom tools gained permission policies. Under `auto`, the server checks each call. Under `always_ask`, you approve each call yourself. In both cases your application must run only the calls that are allowed. API responses also started to show `always_allow` on custom tools that have no policy, so users of the `ant` CLI had to update it before their next `ant apply`.

## May the agent work at all?

A policy acts on single calls, whereas a pause acts on the whole agent. Pausing arrived on December 9, 2026 in self-hosted Claude Managed Agents. One request interrupts the sessions that the agent is running and refuses new work until the agent is unpaused. A pause is not a guarantee of total silence, since some work can continue during it.

## Who is the agent to an MCP server?

Workload authorization grants, a part of agent identity, address MCP servers that demand authorization. They launched in beta twice:

- **Claude API, December 8, 2026.** An agent can call an OAuth-protected MCP server as itself, and you store no secret. Use required an access request at https://claude.com/form/workload-authorization-grants.
- **Self-hosted, December 9, 2026.** Your server can obtain an OAuth access token for each agent, which takes the place of a token that you supply. Agents can then reach MCP servers protected by an authorization server.